**Cause and fix: no entry for the wait tool**

`a request with a running or late result needs an entry for the wait tool` is part of a 400 error message from the Claude Messages API. It appears when `messages` hold a running result (`status: "running"`) or a late result (one following an earlier result of the same call) while `tools` has no wait tool entry. Declaring the wait tool in `tools` fixes it. A custom tool named `wait` doesn't satisfy the rule, so rename that tool and its earlier calls in `messages` beforehand.